# Scenario: leaving Claude Code to finish a job

A maintainer in mid-May 2026 wanted Claude Code to work through a failing test suite with little supervision. Three features from that week addressed three different ways the work could fall short.

The first risk was that Claude would stop before the job was complete. The `/goal` command, added in Claude Code 2.1.139 (May 11, 2026), set a completion condition, and Claude kept working across turns until the condition was met. The maintainer could follow live elapsed time, turns, and tokens in an overlay panel. The command worked in interactive mode, with `-p`, and in Remote Control.

A second concern was the project's `PostToolUse` hook, which rejected edits that broke style rules. The maintainer wanted Claude to see the reason and carry on. Version 2.1.139 had added the `continueOnBlock` config option for `PostToolUse` hooks, and setting it to `true` fed the rejection reason back to Claude and continued the turn.

The third question was how to configure extra sessions running in the background. Version 2.1.142 (May 14, 2026) added flags to `claude agents`, the command that opens agent view (a Research Preview at its 2.1.139 release), for configuring dispatched background sessions:

- `--add-dir`, `--settings`, `--mcp-config`, and `--plugin-dir`
- `--permission-mode` and `--dangerously-skip-permissions`
- `--model` and `--effort`